# Worked example: GitHub requests in a session with Anthropic-managed git

A team runs Claude Code sessions behind a self-hosted Agent Proxy and starts its runners with this setting:

```
CLAUDE_RUNNER_USE_GIT_PROXY=1
```

The flag `--use-anthropic-git-proxy` is the other way to start such runners. Their sessions get Anthropic-managed git, the git access that claude.ai sets up for a session.

Claude pushes a branch with `git` and then opens a pull request with `gh`.

1. **Decryption.** The proxy decrypts the requests to github.com, which serves git, and to GitHub's API host. GitHub's upload and archive hosts get the same treatment. The relay works for `git`, `gh`, and any other program in the session that trusts the proxy's interception CA, the certificate authority that lets the proxy decrypt sessions' requests.
2. **Header removal.** `Authorization`, `Proxy-Authorization`, and any headers the team strips are taken out. If `gh` sent a token in `Authorization`, that token isn't used.
3. **Relay.** The proxy sends each request to Anthropic whole, including its cookies, the tokens in its query string, and its body. A token that a tool wrote into the query string or body reaches Anthropic.
4. **The request to GitHub.** Anthropic makes the request as the session's GitHub identity and receives GitHub's response.

All of this team's repositories are on github.com, yet the relay can also include requests to a GitHub Enterprise host that the organization has registered with Claude.

Later, Claude posts to an allowed internal build service. That request isn't relayed. Anthropic gets a check describing it, and today checks leave out request and response bodies, which pass directly between the proxy and the host. Had the host been Anthropic's, the body would have reached Anthropic or the provider that serves the site.